**How do I see what Claude has remembered about me, and can I change it?**

Open your settings in the Claude app and look at the memory summary. This is the single place where Claude captures all of its memories, and it shows exactly what Claude remembers from your conversations. To change it, chat with Claude: you can update the summary that way at any time. You can also steer the feature by telling Claude what to focus on or what to ignore, and Claude adjusts the memories it references based on those instructions.